Ruby LSP, a plugin that integrates the Ruby Language Server into Claude Code, provides go-to-definition, hover documentation, code completion, signature help and diagnostics. Go-to-definition locates where a piece of code is defined, signature help shows the parameters of a method, and diagnostics report problems found in the code. Once the plugin is enabled, a user can ask Claude Code something like "go to the definition of this method."